# Questions and answers on the finance plugin's audit-support skill

**What is the skill for?**
Audit-support belongs to the finance plugin in Anthropic's knowledge-work-plugins GitHub repository. It supports SOX 404 compliance through control testing methodology, sample selection and documentation standards. Its intended uses are generating testing workpapers, selecting audit samples, classifying control deficiencies, and preparing for internal or external audits. The frontmatter sets `user-invocable: false`. It does not provide audit or legal advice.

**Which quantitative factors make an account significant?**
There are three: a balance above the materiality threshold (typically 3-5% of a key benchmark), high transaction volume that raises the risk of error, and exposure to significant estimates or judgment.

**Which key assertions does it give for inventory and fixed assets?**
Inventory has existence, valuation and completeness. Fixed assets have existence, valuation, completeness and rights.

**What about equity and financial close/reporting?**
Equity is assigned completeness, accuracy and presentation. Financial close/reporting is assigned presentation, accuracy and completeness.

**Which sampling method is the default?**
Random selection is the default for transaction-level controls with large populations. All transactions subject to the control in the period are defined as the population and numbered in sequence, and a random number generator picks items with equal probability. The method is statistically valid, defensible and unbiased in selection, but it can miss high-risk items and needs a complete population listing.

**When does targeted selection apply?**
Targeted, or judgmental, selection supplements random selection for risk-based testing. It becomes the primary method when a population is small or highly varied. It directs testing effort efficiently at the highest-risk items, although it is not statistically representative and may over-represent certain risks.